Claude's view of order data is limited to what the signed-in person is able to see, because Claude acts as that person's user on the platform. A single sign-in covers all of the organizations the person is a member of. This is how access works in the Pipe17 connector from the Claude marketplace, where users authenticate with their own Pipe17 account.